Reusing one agent across many runs shapes the per-invocation code for conversational and Outcome agents in Claude Managed Agents. Creating an agent per run is the #1 anti-pattern, so a single Python script puts `agents.create()` under `if not os.getenv("AGENT_ID"):`. The recurring steps are:

1. Load the IDs from config or env.
2. Call `sessions.create(agent=AGENT_ID, environment_id=ENV_ID, async_tools={"type": "enabled"}, resources=[...], vault_ids=[...])`.
3. Print the live view, `https://platform.claude.com/workspaces/default/agents/sessions/{session.id}`, swapping `default` for the workspace slug.
4. Smoke-test when the job has external dependencies.
5. Open the stream, send the kickoff and loop.